**Redacted thinking blocks**

A redacted thinking block is what the Claude API sometimes returns in place of readable reasoning text when extended thinking is enabled. Extended thinking normally shows Claude's reasoning in a thinking block ahead of the final answer. The redacted form appears when Claude's thinking process gets flagged by internal safety systems, so an application can't count on every response containing reasoning that a person can read.